**Comparing the two scripts of web-artifacts-builder**

The web-artifacts-builder skill, published in Anthropic's anthropics/skills GitHub repository for building complex claude.ai HTML artifacts, relies on two shell scripts. Its stack is React 18, TypeScript, Vite, Parcel for bundling, Tailwind CSS and shadcn/ui, and the scripts divide the work of putting that stack to use.

| | `scripts/init-artifact.sh` | `scripts/bundle-artifact.sh` |
|---|---|---|
| When it runs | Before development | After the generated code has been edited |
| What it produces | A fully configured React project | A single HTML file |
| Path aliases | Configures `@/` aliases | Creates a `.parcelrc` config with path alias support |
| Parcel's part | Configured for bundling via `.parcelrc` | Used to build, with no source maps |

The initialization script supplies the development environment. Its project runs React and TypeScript via Vite and uses Tailwind CSS 3.4.1 with the shadcn/ui theming system. It ships with 40+ shadcn/ui components already installed and includes all Radix UI dependencies. The project is compatible with Node 18+, since the script auto-detects and pins the Vite version.

The bundling script handles packaging. It installs four bundling dependencies: parcel, @parcel/config-default, parcel-resolver-tspaths and html-inline. After creating `.parcelrc` and building with Parcel, it uses html-inline to inline all assets into one HTML file.

Vite and Parcel thus appear at different points. Vite is how the React and TypeScript project is set up, while Parcel performs the build that becomes the final artifact.